A student who runs her theatre club's Tumblr blog has rehearsal photos that can appear whenever there is room, a ticket announcement that must go out at a set hour, and several unfinished posts. Her last plan asked for more posts than she could write.

The tumblr-editorial-calendar skill, part of the Tumblr Posts Skills - Automations.app plugin in the Claude marketplace, is described for this job. The listing gives it three tasks. It plans an achievable Tumblr publishing calendar, which speaks to her overloaded plan. It distinguishes regular queue slots from fixed-time scheduling, so the photos can be treated as queue items and the ticket announcement as a post tied to a specific time. It also preserves draft states, which matters for the posts that she has not finished.

The plugin contains 14 Agent Skills, and she can add it by selecting "Add to Claude" on its claude.com page.